**My dev server needs an API secret, but I don't want it in `launch.json` because that file gets committed. I added it to my saved environment in the Claude Desktop Code tab and the server still can't see it. What gives?**

Dev servers in the Code tab don't receive variables from a saved environment, and they don't receive the ones in `~/.claude/settings.json` either. To keep the secret out of `launch.json`, put it in one of these places:

- On macOS or Linux, export it in your shell profile.
- On Windows, add it as a user or system environment variable.
- On any platform, save it in the local environment editor, provided you can open that editor.

Whichever you choose, restart Claude Desktop afterward so the dev server picks it up.